While tidying his Claude account, a contractor named Felix disconnects a project app. The next morning two widgets on his iPhone, both made in chats with Claude for iOS, have gone empty.

The first used the app directly. When an app is disconnected or its connector is turned off, a custom Claude widget that uses it loses its saved data.

The second is a digest that gets the app's content from a scheduled task. That kind of widget loses its data if Claude also listed the app in the widget, which was the case here. The task itself keeps running. Its last content comes back once Felix connects the app again and opens the Claude app.

Custom widgets are in beta on the Pro, Max, and Ultra plans.